**Q: I'm new to this. I have my mailing list in a CSV file, and I track a few extra details about each person. Can the Resend connector for Claude help me get everyone in?**

The Resend connector in the Claude marketplace manages CSV contact imports, with tools that include `create-contact-import` and `get-contact-import`. For the extra details, it supports custom contact properties, which are custom attributes on a contact. The connector can create, list, get, update and remove those properties. It offers the same five operations on the contacts themselves. It also manages each contact's segment memberships (which audience segments the person belongs to) and topic subscriptions (which subscription topics the person is signed up for).